**If `idp_hint=claude` is in the URL, the request came from Claude, right? I'd like to skip our consent step to save a click.**

That assumption is unsafe. Anyone can append `idp_hint=claude` to a URL, so it tells you nothing reliable about the person or about the OAuth client behind the request. In connector sign-up with Claude (beta), your authorization server must show its permission screen every time. That is the page where a person allows a client to access their account with you, and it is their chance to notice a client that isn't Claude.

Display three details there:

- The name of the client
- The host of the client's `redirect_uri`
- The email address on the person's account with your product